A Claude Code status line, the script-driven bar at the bottom of the interface, suits four common needs. It lets you monitor context window usage as you work. It lets you track what a session costs. It helps you distinguish sessions when you work across several of them. It also keeps your git branch and git status visible at all times. Your configured script decides which of these values the bar prints.